**Five blocked navigations, one line of text**

A driver whose request hook blocks five navigations between state reports doesn't produce five messages for Claude. The beta SDK browser toolset (Python and TypeScript) collapses them into a single line that names no URL. Look for it as text outside the `browser_state` block, because the API doesn't count refusals as state changes. The driver supplies the underlying entries in `state_changes`, one `BetaNavigationRefused` for each block, written `{ type: "navigation_refused" }` in TypeScript.